# KoalaFix: One Memory Across Several AI Tools

A software team whose members use different AI assistants can end up with a decision known in one assistant and absent from the others. KoalaFix, a connector listed in the Claude marketplace, addresses this by giving such a team one shared memory. It is built for software teams of 3 to 15 people.

The design rests on a single hosted server. Claude, Claude Code and whatever other AI assistants the team uses all connect to that server over MCP. Since they reach the same place, a note saved from one assistant can be recalled from a different one. Something recorded during a session in Claude Code, for instance, can later be recalled from Claude.

The memory carries information about its own contents and about the team's activity. A fact shows who checked it and when the check took place. Agents can also see who is working on what.

A memory that many people write to needs a rule for contradictions. When two people save different values in KoalaFix, the one with more standing wins. When standing is tied, KoalaFix opens a dispute, and a person settles it.

KoalaFix's marketplace listing also states two limits on what enters the memory. The server receives only what Claude sends in a tool call, and it refuses notes that look like secrets or keys.